Extension triggers in Claude Code, the recurring situations that signal when to add a feature, also indicate when to update one you already have. A repeated mistake or a recurring review comment means CLAUDE.md, the persistent context loaded every conversation, needs an edit; a one-off correction in chat is the wrong fix. A workflow you keep tweaking by hand means the skill behind it needs another revision.